**Review comments on a team runbook for Claude Code sessions**

The draft under review:

```text
1. If a resumed session warns that its agent "is no longer available", dismiss it. It shows once.
2. Project agents are always found, wherever you resume from.
3. If agent view shows "No LLM gateway", check the project's settings and reopen the row.
```

**Line 1.** The warning repeats on every resume, because Claude Code doesn't save the fallback to default tools. Tell readers to act on it. They can re-create the agent at `.claude/agents/<name>.md` in the session's project, or at `~/.claude/agents/<name>.md` for a personal agent, and resume again. They can also resume with `--agent <name>` naming an agent that exists. Add that the built-in `claude` agent never triggers the warning, and that sessions using `--input-format stream-json` don't show it because the Agent SDK supplies agents after startup.

**Line 2.** This holds only under a condition. Claude Code searches the session's original directory first when that workspace is trusted, then the directory you resume from, and the warning lists just the directories it searched. For a project-scoped agent whose original directory isn't trusted, run Claude Code there once, accept the trust dialog, then resume.

**Line 3.** Name the files and the command. For someone who used agent view in a project whose settings set the LLM gateway, `ANTHROPIC_BASE_URL` and its API key or token belong in an `env` block that a respawned background session reads. The two files are `~/.claude/settings.json` and `.claude/settings.local.json` in the session's own project. After the edit, `claude respawn <id>` works from any folder.